**Memo to an engineer automating EFS storage in Rust**

You asked how much of the Google Cloud Storage setup for customer-owned storage can run from a Rust program. The feature belongs to Enterprise Frontier Safeguards (EFS), which is in beta, and it keeps a workspace's Sealed Safety Data in our own bucket.

**Plan for a manual pause.** The Admin API route has four moves: register the bucket with the API, download a Terraform file from the Claude Console, apply it, and activate the bucket with the API. Your program can own the first and last. The file comes only from the Console. Without the API, the route is to download the file, apply it, and test the result.

**Confirm the Console side works first.** Have an Organization Admin open the Data retention page (platform.claude.com/data-controls/retention) in the Anthropic organization whose workspaces will use the bucket, select **Organization**, and look for **Connect storage**. On Claude Platform, the dialog offers **Google Cloud Storage**. On Claude Models on Google Cloud (Anthropic managed), it skips the provider choice and fills in the project number; different behavior signals the wrong organization, and the fix is to open the Console from that project. A missing or unavailable **Connect storage**, or a **Not available yet** label on **Google Cloud Storage**, goes to our Anthropic account team.

**Enable the Admin API methods.**

```
cargo add anthropic --features admin
```

**Don't port text matching from other languages.** In the Python, TypeScript, C#, Go, Java, PHP and Ruby SDKs, a refused request fails with an error whose text holds the entire response body, and `error.details.error_code` can be found there. A Rust error's text doesn't carry the body. Read the code by calling `error_code()` on the API error.